**Avoiding task suggestions that Claude can't carry out in a Slack channel**

What Claude can do in Slack varies by channel, so a task that is possible in one channel may be out of reach in another. If Claude has not been grounded in the current channel's access, it may suggest work it can't do there. A Claude Tag user can head this off by opening a new channel with an access question:

```text
@Claude what can you access from this channel?
```

This is a suitable first message in any new channel.